While reviewing a pull request, a senior engineer notices that a colleague copied a configuration snippet from a forum. It pulls in an add-on for managing the company's Anthropic organization, but the address it installs from looks unfamiliar. She has to decide whether that matters.

It does. For the Anthropic Terraform provider, `anthropics/anthropic` is the only official source address. The provider's README gives the reason: "A provider runs with access to your Anthropic credentials, and one installed from any other address could read them."

She asks her colleague to make the `source` line in the `required_providers` block read exactly as follows:

```hcl
anthropic = {
  source  = "anthropics/anthropic"
  version = "~> 0.5.1"
}
```

With that address, `terraform init` installs the provider that Anthropic maintains from the Terraform Registry.